The morning after a podcast platform moved its transcript-editing agents to company logins, an engineer finds his agent list empty. Fetching a known ID looks as if the agent never existed. He asks a teammate to share hers.

Nothing was deleted. On a self-hosted Claude Managed Agents server with single sign-on, a caller with the `developer` or `user` role can't see a resource that someone else created. Such a resource is absent from lists, and a request for its ID gets the same answer as a request for an unknown ID. This covers everything created with the server API key, the shared key, before single sign-on was turned on.

His teammate can't help by sharing, either: neither role can share a resource with another caller or with a group. The earlier resources remain visible to the `admin` role and to the server API key, which see and change everything.